**Jackson is already in our project. What's the shortest path from a Claude response to a `JsonNode` when the Java request used a raw schema?**

Pull the first text block's string out of the response, then give it to `readTree`. With structured outputs, Claude's schema-following JSON comes back in a text content block. In the Claude Java SDK, stream over `content()`, flat-map each block's `text()` so that only text blocks remain, and take the first:

```java
String json = client.messages().create(createParams).content().stream()
    .flatMap(contentBlock -> contentBlock.text().stream())
    .findFirst()
    .orElseThrow()
    .text();

JsonNode contact = new ObjectMapper().readTree(json);
IO.println(contact);
```

Here `createParams` is the `MessageCreateParams` that carries your schema in its `outputConfig`. The `orElseThrow()` call throws if the response has no text block. Import `JsonNode` and `ObjectMapper` from `com.fasterxml.jackson.databind`.